**The round-0 diagnostic in a Claude cost-reduction search**

The round-0 diagnostic is a preliminary check in an eval-driven search for a cheaper configuration of a Claude-powered app. It runs before any money is spent on the model × effort grid, the layout with Claude model tiers as rows and effort levels as columns. The diagnostic reads three signals about the workload: output-token share, turns per task, and effort sensitivity, meaning how the workload responds when the effort setting changes.